A connection is what gives Claude Tag (Claude working in Slack channels) a credential of its own for an external system. None exists until an Owner adds one; on the Enterprise plan, a Claude Tag admin or a channel manager can add one too. Organizations that handle protected health information (PHI) should leave the EHR and clinical tools unconnected. To confirm what an approved channel actually has, read its `Claude’s access` table, which shows the resolved set. Members' personal connectors are a separate path from these connections.